**Q: I hit Shift+Up in Claude Code and got a prompt saying "Change effort level?". I assumed switching effort was free and instant. Why is it asking?**

Switching isn't always free. When Claude Code shows **Change effort level?** after you press one of the effort shortcuts (`Shift+Up` or `Ctrl+X =` to raise the level, `Shift+Down` or `Ctrl+X -` to lower it) and you confirm, Claude's next response can be slower and more expensive. The cause is a prompt cache miss.

If you confirm, the effort level, which balances token spend against capability, moves one step and stays changed for the current session only. Decide whether the new level is worth a possibly slower, costlier next reply before you accept.